Before a nonconformance report (NCR) in the claude-for-manufacturing plugin may move down its chain of skills, it has to show who approved it and when. The NCR contract captures those two items as `approved_by` and `approved_at`, each required to proceed. They fall under rule 8 of the shared contract rules, as does the field every NCR must carry to mark itself `draft`, `approved` or `rejected`, which is `approval_state`.